**Experienced with cursor APIs, so a quick check: does every Claude API list return a `prev_page`, and is there a separate parameter for it?**

No on both counts. Only `GET /v1/sessions`, in the beta Sessions API for Claude Managed Agents, returns `prev_page`. The field is the cursor for the previous page, and it is `null` on the first page. There's no separate parameter for going backward: the `page` query parameter accepts either cursor and fetches the adjacent page in that direction.

```
GET /v1/sessions?page=<next_page value>
GET /v1/sessions?page=<prev_page value>
```

The first request moves forward and the second moves back. Code for any other list endpoint shouldn't expect a `prev_page` field.